Before deep debugging of a Zoom Video SDK Android integration, a developer can run through a short preflight checklist. The partner-built Zoom plugin in Anthropic's GitHub repository `anthropics/knowledge-work-plugins` includes one. Following it is recommended as an operational convention, but the skill does not require the file, and the skill is entered through `SKILL.md`. The checklist is titled the Video SDK Android 5-Minute Preflight Runbook, and its path is `partner-built/zoom-plugin/skills/video-sdk/android/RUNBOOK.md`.